A clinical study protocol needs a framework: a formal title page, compliance statements, a summary of the study, an introduction, objectives, a design and criteria for the study population. In Anthropic's anthropics/healthcare repository on GitHub, this opening part, the title page plus Sections 1-6, is produced by one subskill of the clinical-trial-protocol Claude Code skill. That subskill is defined in the file `references/02-protocol-foundation.md` and is titled "Step 2: Clinical Protocol Foundation."